# Worked example: retiring a Pro account bought through Google Play

Mateo bought Claude Pro through Google Play using his work email address. His company has since added him to its Claude Team plan on that same address. He wants to close the personal account and doesn't want any of its work moved into the organization.

He opens Claude on the web and clicks his name in the lower left corner. The blue checkmark is next to his personal account, so he clicks the organization account to switch. From there he goes to Settings > Account > Close your personal account and selects "Start fresh."

The next screen gives him two choices, "Download your data" and "Delete your data." Neither one keeps the account alive: under both, it closes and its data will be deleted per Anthropic's data retention practices. The only difference is whether he receives a copy, and he picks the download.

Before going further, Mateo thinks about the spreadsheets he uploaded to a project. The copy will contain his chats, projects, and memory, but original uploaded files aren't part of it. He checks that the spreadsheets are still on his laptop.

He then confirms and clicks "Delete account," knowing the step is final. His Team organization account is untouched. When the download email arrives, he saves the file right away, because the link expires after 24 hours and may work only once.

The subscription needs one more check. For a Google Play purchase, Anthropic asks Google Play to cancel the plan, and the subscriber should confirm that it happened. Mateo opens Google Play to look, ready to cancel there if Pro is still active.